`GetAudioRawdataHelper()` and `createRenderer()` are the entry points for raw media in the Zoom Meeting SDK for Linux quick start from the Zoom plugin's `meeting-sdk/linux` skill (anthropics/knowledge-work-plugins). Both are used after `StartRawRecording()`. The audio helper's `subscribe` method takes an audio delegate. For video, `createRenderer` produces an `IZoomSDKRenderer` with a video delegate, the resolution is set to `ZoomSDKResolution_720P`, and the renderer subscribes to a user ID.

```cpp
auto* audio_helper = GetAudioRawdataHelper();
audio_helper->subscribe(new MyAudioDelegate());

IZoomSDKRenderer* video_renderer;
createRenderer(&video_renderer, new MyVideoDelegate());
video_renderer->setRawDataResolution(ZoomSDKResolution_720P);
video_renderer->subscribe(user_id, RAW_DATA_TYPE_VIDEO);
```